**`block.type` keeps an adaptive-thinking agent independent of block position**

`block.type` labels each item in `response.content` as `"thinking"`, `"tool_use"` or `"text"`. With adaptive thinking on the Claude API, a response may contain a tool call and no thinking ahead of it, as the second turn of Anthropic's `claude-opus-5-6` example shows. Branching on the type, and appending the content whole, handles responses with and without thinking through the same Python code.

```python
for block in response.content:
    match block.type:
        case "thinking" if block.thinking:
            print(f"[thinking] {block.thinking}")
        case "tool_use":
            print(f"[tool_use] {block.input['id']}")
        case "text":
            print(f"[text] {block.text}")
messages.append({"role": "assistant", "content": response.content})
```